Enterprise Frontier Safeguards (EFS) setup on Claude Platform carries two commitments about storage and encryption. After an organization attaches its bucket, no other Anthropic organization can use that bucket for customer-owned storage. A customer-managed key is optional in this setup, but attaching one is permanent, so the organization should be sure of the key before it attaches it.